**Why a custom connector or desktop extension is missing from the dashboard**

A developer who looks for a custom connector, or for a local MCP server packaged as a desktop extension, in the Claude developer portal's list of submissions will not find it. Submissions from other organizations are absent too. This is how the Claude directory submissions dashboard is scoped: it handles directory-listed remote MCP servers, and each organization sees only what it submitted itself.